On each request in Claude Code, a block of instructions about tool use, safe behavior, and response formatting comes before anything in your conversation. That block is the system prompt, and it is also where the prompt cache begins, as its first layer. To keep those instructions and extend them, pass `--append-system-prompt`. To substitute your own instructions for them, pass `--system-prompt`.